Some agent actions may need a person's approval first, for example communicating with an external party, making a high-value transaction or accessing a sensitive category of data. In Claude Code, both hooks and the "ask" parameter in settings.json provide native support for such review points. Anthropic's "Zero Trust for AI Agents" guide says their thresholds should weigh security against operational efficiency, and it calls the conditions that require human review escalation triggers.